# Adding a marketplace and installing a plugin in one Claude Code command

A Claude Code plugin brings skills, agents, hooks and MCP servers. A marketplace is a catalog of plugins, and Claude Code has to know about a marketplace before it can install from it. The `--marketplace` option on the install command merges the two steps: it names a marketplace that hasn't been added yet and installs a plugin from it.

The value of `--marketplace` is a source, in any form that `/plugin marketplace add` accepts, such as GitHub `owner/repo`, a git URL or a local path. The plugin name stands alone, with no `@marketplace` suffix.

**Inside a session** (Claude Code v2.1.275 or later), the slash command does the work. The source can't contain spaces here.

```text
/plugin install deploy-helper --marketplace your-org/plugins
```

What happens next depends on the version and on the kind of source. On v2.1.339 or later, typing the command with a git address such as `owner/repo` installs the plugin at user scope, meaning it is enabled for you in every project on the machine, and no confirmation step appears. On earlier versions, or when the source is a local path or a hosted `marketplace.json` URL, you confirm a marketplace you haven't added yet and then choose an install scope in the plugin's details.

**From the shell** (Claude Code v2.1.292 or later), no session is needed:

```bash
claude plugin install deploy-helper --marketplace your-org/plugins
```

This form adds the marketplace without asking for confirmation and then installs the plugin. The two forms have different minimum versions, so a machine running a release from v2.1.275 up to, but not including, v2.1.292 can use only the session form.